The default quota of Claude in Amazon Bedrock, the Messages API offering on the `bedrock-mantle` endpoint, is measured in tokens per minute (TPM) and is set at 2 million input TPM. A customer who needs more throughput can ask for an increase. Requests for as much as 5 million input TPM and 500,000 output TPM need no additional approval from Anthropic.